Tomasz edits translations all day and built a custom keyboard shortcut for Claude Code that looks up a glossary file on every press. It worked until he installed a second add-on that also reacts to the keyboard, and now presses sometimes do nothing.

Both add-ons are mods, plugins with hooks that react to events, and both use the `ui.key` event. All `ui.key` hooks together get 50 milliseconds of combined execution time for one key press. That total includes mods API calls, so his file read with `$.fs.read` uses up part of the shared budget. Claude Code skips a hook that exceeds a time limit.

Tomasz should take the slow lookup out of the key handler so the work per press stays small. The `ui.key` event requires Claude Code v2.1.333 or later.